After a planning call for a charity gala, the event coordinator has a page of rough notes and a long chat with Claude about what must happen next. None of it is visible to his colleagues yet, and nobody knows who is responsible for what or by when.

If his team works in Wrike, the Wrike plugin for Claude addresses that gap. According to its marketplace listing, the plugin turns chats into projects, tasks and timelines that a team can see and execute. The listing also says users can pull in meeting notes, assign owners and set due dates, "all without switching tools". For the coordinator, that means bringing the call notes into the conversation and giving each task an owner and a date from there. The plugin is added through the "Add to Claude" link at claude.com/marketplace/plugins/wrike.